**We can't define "correct" for our Claude API brainstorming feature, but I'm curious what lower effort would save. Options?**

Run the effort sweep in cost-only mode. The matrix of tasks and effort settings stays the same, minus the pass-rate column. For each task, lay the outputs from every effort setting side by side, so that a person who knows the product can judge quality directly.

State in the report that the cost-only mode ran, and don't invent a grader to fill the empty column. Effort is a tradeoff lever, one that exchanges cost for intelligence, so with no outcome check the change itself remains an unapplied proposal. The sweep shows you the costs and the outputs; clearing the change takes an eval.